**`openssl x509 -fingerprint -sha256` for an MCP tunnel CA**

`openssl x509` with `-fingerprint -sha256` prints the SHA-256 fingerprint of a certificate. For the certificate authority (CA) of a Claude Enterprise MCP tunnel, run it in the directory where `ca.crt` is stored, and pipe the output through three filters:

```bash
openssl x509 -in ca.crt -noout -fingerprint -sha256 | cut -d= -f2 | tr -d : | tr A-F a-f
```

`cut -d= -f2` keeps the part after the equals sign, `tr -d :` removes the colons, and `tr A-F a-f` lowercases the hex digits. CA replacement procedures require a terminal with OpenSSL 3.